**How to start an Enterprise Admin Console deployment of Claude Desktop 3P**

These steps take an administrator from no organization to a saved connection in the Enterprise Admin Console, the Anthropic-hosted place to manage Claude Desktop 3P settings.

**Check existing devices first.** Devices that already have a Claude Desktop configuration need migration preparation before anyone signs in. Claude Desktop can bring users' earlier work along, but whether it does so by default depends on your inference provider.

**Request the organization.** Ask your Anthropic representative for the Enterprise Admin Console and name a Primary Owner. Anthropic creates a Claude Enterprise organization for the deployment and emails an invitation to the person you named. Only someone with the Owner or Primary Owner role in the new organization can carry on with setup.

**Connect your identity provider.** Set up single sign-on before you invite users. It is recommended but optional. If you skip it, invited users sign in with their work email address.

**Save a connection.**

1. Sign in at claude.ai and switch to the new organization.
2. Go to **Organization settings > Desktop 3P > Connection**.
3. Choose your inference provider, the service that will receive model requests, and choose how users authenticate to it.
4. Click **Save changes**.

If you already have a configuration file, you can import it instead of filling in these choices.

**Review the other settings pages.** Do this last, because those pages can be saved only after a connection has been saved.